A plugin can finish connecting at an awkward moment: the assistant's turn is paused and its last block is a server-tool result. Sending text in a system message at that point works on the Claude API, yet announcing the plugin's tool there fails with a 400. The paused turn has to be resumed before the announcement, which needs a user message, for example the `tool_result` turn, in front of it. This ordering applies to any `role: "system"` message carrying a tool change such as `tool_addition` (beta `mid-conversation-tool-changes-2026-07-01`).